**When a proxy rejects compaction requests**

A tabletop role-playing app keeps campaigns going in sessions that last for many hours of play. Model calls pass through a home-built proxy that forwards only the request types it recognizes, and it turns away compaction requests. The operator is upgrading self-hosted Claude Managed Agents from 0.17.0 to 0.20.0 and needs long campaigns to survive.

With a model gateway, proxy, or inference provider that refuses compaction requests, long sessions fail after an upgrade from 0.17.0 or earlier unless `compaction.summary_triggers` is configured. Under that setting, list each model ID with a token count that is 60% of the model's context window.

The count is worked out for each model. A context window of 200,000 tokens, for example, gives 120,000. An app that uses several models needs an entry for each ID.